Setting up keyless Claude API access for a comic-book lettering tool, Dmitri downloads his identity provider's public signing keys to paste into Terraform and wonders what to type as the audience.

Neither step is usually needed with Workload Identity Federation. A federation issuer represents the service that signs your workloads' tokens, and it should find its signing keys through OIDC discovery. Avoid inline keys in the issuer's `jwks` attribute, because they rotate only when you change the configuration. In Anthropic's Terraform provider, this GitHub Actions issuer relies on discovery:

```hcl
resource "anthropic_federation_issuer" "github" {
  name       = "github-actions"
  issuer_url = "https://token.actions.githubusercontent.com"
}
```

As for the federation rule that matches those tokens, set `audience` only if your workloads mint tokens with a custom audience. Dmitri's workloads don't, so he leaves it out.